A freelance developer building a research assistant for a small consultancy had a budget problem. Claude Fable 5 gave the quality of answers she wanted, but she needed something that cost less to run and came near it in capability. She also needed to know exactly what string to put in her code.

Claude Opus 5 is Anthropic's answer to that trade-off. In its changelog, Anthropic describes the model as "thoughtful and proactive" and says it gets close to the frontier intelligence of Claude Fable 5 for half the price. The wording is "close to", so Anthropic presents Opus 5 as approaching Fable 5 at a lower cost.

Each model has an ID that identifies it, and the ID for Claude Opus 5 is:

```
claude-opus-5
```